**Token usage for particular RBAC groups**

Group membership on the day of the usage, measured in UTC, decides whether a user's tokens count toward an RBAC group filter in Get Token Usage By Dimension. Belonging to any one of the listed groups that day is enough, while usage that has no group attribution is always excluded. On this beta Claude API endpoint, `GET /v1/organizations/analytics/usage`, the groups go in `rbac_group_ids[]`, which holds as many as 100 bare group UUIDs or tagged `rbac_group_...` IDs.

```
GET /v1/organizations/analytics/usage?starting_at=2026-04-01T00:00:00Z&rbac_group_ids[]=rbac_group_...&rbac_group_ids[]=<group UUID>
```